Token counts measured on earlier Haiku models understate what Claude Haiku 5.5 uses. The same input text yields approximately 30 percent more tokens than on Claude Haiku 4.5, with the exact increase depending on content. Large images count as more visual tokens, which raises cost, and Messages API requests that omit `thinking` run with adaptive thinking. Prompts should be counted again with `model` set to `claude-haiku-5-5`, and `max_tokens` limits and cost estimates revisited from the new numbers.